Writing `nullable: true` because `"null"` was not allowed as a type was one custom restriction in OpenAPI 3.0, whose schemas were an "extended subset" of JSON Schema. Version 3.1 of OpenAPI moved to complete alignment with JSON Schema 2020-12 at the cost of breaking changes, and tooling became more compatible while ecosystem confusion dropped. This history serves as the precedent in SEP-2106 (created 2026-01-06, Final), the Model Context Protocol (MCP) proposal that conforms tool `inputSchema` and `outputSchema` to JSON Schema 2020-12.